A 20-minute fix can turn into a 3-hour investigation when every debugging step demands deep system context and correlation work. Anthropic gives this as the reason that the usual methods, although they do work, are slow. The four methods in question are reading logs and stack traces, recreating the problem on a local machine, deploying extra instrumentation, and going through recent code changes. The account appears in the October 2025 article "Fix software bugs faster with Claude."